Legora is a legal technology company based in Europe. It builds AI-powered tools meant to help law firms and in-house legal teams work more efficiently. Anthropic's customer story about Legora files the company under the legal industry, gives its size as small, and lists the Claude Platform as the Anthropic product it uses. Max Junestrand is the company's CEO.